**`ask` tools when no prompt can be answered**

The organization control `ask` on a claude.ai connector tool normally makes Claude Code prompt on every call. In the `dontAsk` permission mode, and in a `-p` run with nothing to answer the prompt, Claude Code denies the call instead. A cloud scheduled task can run without that tool instead of waiting for approval. The setting doesn't reach Claude Code in the Claude desktop app's local and SSH sessions, where ordinary permission rules apply.